Claude Code 2.1.75 carried a breaking change for managed settings on Windows. It removed the deprecated fallback location for the managed settings file:

```
C:\ProgramData\ClaudeCode\managed-settings.json
```

The path to use in its place is:

```
C:\Program Files\ClaudeCode\managed-settings.json
```

The file name, `managed-settings.json`, is identical in both, as is the `ClaudeCode` folder. The parent directory is what differs: `Program Files` replaces `ProgramData`.